**Default interview loop in job-post-builder for a mid-senior IC at a bigger company?**

Five stages. For a mid-senior individual-contributor (IC) role at a larger company, the job-post-builder skill in Anthropic's Small Business plugin defaults to:

| Stage | Interviewer | Focus |
|---|---|---|
| Phone screen | Recruiter | Communication, baseline fit, logistics |
| Hiring manager interview | Hiring manager | Scope, ownership, role-specific depth |
| Peer interview | Team member | Collaboration, working style |
| Skills or case exercise | Senior IC | Relevant technical or domain depth |
| Final or culture interview | Skip-level or exec | Values, long-term trajectory |

Claude suggests this when the user does not yet know their process, and confirms it before going further.